**Pre-launch checklist: shipping a feature built on Resumable Messages**

Before a product depends on Resumable Messages, four items deserve a check. The feature belongs to the Claude API and lets a single assistant turn stretch over several requests: a long response pauses, the API hands back a resumption token, and a later request carrying that token lets Claude pick up where it stopped rather than begin the answer again.

**1. Release status.** Resumable Messages are in beta. Requests carry the `anthropic-beta` header with the value `resumption-2026-10-08`.

**2. Terms.** As a beta feature, it is provided under your agreement with Anthropic, such as the Commercial Terms of Service, together with the Beta Services section of the Service Specific Terms.

**3. Model.** Confirm that the model ID in your configuration appears here:

- Fable: `claude-fable-5-2`, `claude-fable-5-1`, `claude-fable-5`
- Mythos: `claude-mythos-5-2`, `claude-mythos-5-1`, `claude-mythos-5`
- Opus: `claude-opus-5-6`, `claude-opus-5-5`, `claude-opus-5`, `claude-opus-4-8`
- Sonnet: `claude-sonnet-5-6`, `claude-sonnet-5-5`, `claude-sonnet-5`
- Haiku: `claude-haiku-5-5`

**4. Platform.** The beta runs on the Claude API, Claude Platform on AWS, Microsoft Foundry, Amazon Bedrock, and Claude Models on Google Cloud in both its Anthropic managed and Google managed forms. Bedrock carries two restrictions. AWS GovCloud is excluded, for Amazon Bedrock and for Amazon Bedrock (bedrock-runtime) alike. On bedrock-runtime, the feature also works through InvokeModel only, so code that calls Converse can't use it.

A service that calls `claude-sonnet-5-6` on Microsoft Foundry passes the model and platform checks. The same service deployed to Amazon Bedrock in AWS GovCloud fails the platform check.